Compared with `text_editor_20241022`, version `text_editor_20250124` of Claude's text editor tool added no capabilities: the two were identical in what they let Claude do with files. The difference was that `text_editor_20250124` was optimized for Claude Sonnet 3.7. Although the identifier ends in `20250124`, its change log entry is dated March 13, 2025, which was when standalone documentation for the text editor tool was introduced.